**Three of our kubeadm clusters report the same issuer URL, `https://kubernetes.default.svc.cluster.local`. For Workload Identity Federation with the Claude API, should I paste all their keys into one inline issuer?**

Keep them apart. When clusters have an issuer URL in common, each cluster's JWKS (its token-validation key set) belongs in a federation issuer of its own, and each rule should bind only to the issuer for its cluster. In `inline` mode you supply the keys yourself, and Anthropic merely compares `issuer_url` with the JWT's `iss` claim without contacting it. Run `kubectl get --raw /openid/v1/jwks` inside every cluster, register three separate issuers from the results, and set each federation rule's `issuer_id` to the matching `fdis_...` ID.